Connected over SSH to a build server, a DevOps engineer named Arjun starts Claude Code and begins to log in. No browser opens. On a second try inside a container, a browser signs him in and then shows a connection error for a `localhost` address.

Claude Code's OAuth login can be finished in WSL2, SSH sessions, and containers without fixing either problem. The terminal shows a separate login URL above its paste prompt.

1. At the interactive login prompt, Arjun presses `c` to copy that URL or selects it in the terminal. With `claude auth login`, he copies the URL that the command prints.
2. He opens the URL in a browser on his local machine and signs in. The browser displays a code instead of returning to `localhost`.
3. He pastes the code into the terminal at the prompt that begins `Paste code here`.